**Q: You.com's CTO talked about making the product "multiplayer." What did he mean by that?**

Bryan McCann used the word for letting people build and share their own AI agents. When Anthropic's customer story on You.com was written, the company planned to enhance its platform with the latest AI capabilities, focusing on customization and multi-agent systems. McCann explained: "We're starting to make it multiplayer, allowing people to configure, create, and share custom agents using the model of their choice." He described work that was just starting, and the agents were not tied to Claude or to any other single model, since users would choose.